**Q: I've always sized `max_tokens` to the length of the answer I expect. With thinking switched on, the reasoning is counted separately, isn't it?**

No. In a Claude Messages API request, thinking tokens count toward `max_tokens`. The limit has to cover the thinking as well as the visible answer, so leave headroom instead of sizing it to the answer alone.

As a reference point, the Claude Cookbook notebook on extended thinking with tool use sets `max_tokens` to 16000 for its Claude Sonnet 5.5 (`claude-sonnet-5-5`) requests, which use adaptive thinking at `xhigh` effort. In the Anthropic Python SDK, those arguments to `client.messages.create` are:

```python
max_tokens=16000,
thinking={"type": "adaptive", "display": "summarized"},
output_config={"effort": "xhigh"},
```